**I got Claude Pro through Google Play. What happens to it when I move up to Team? I don't want to be billed twice.**

For a Pro, Max, or Ultra subscription purchased through Google Play, an in-place upgrade to the Claude Team plan leads Anthropic to ask Google Play to cancel the subscription and refund your unused time. Those refunds usually take one to two weeks.

Since you're concerned about double billing, don't skip the follow-up: open Google Play after upgrading and look at the subscription's status. If your plan is still active, cancel it there yourself.